**I inherited a Claude Platform workspace with Enterprise Frontier Safeguards, and nobody on my team has seen a Safety Case. One setting reads "Not copied to your storage". Could that be related?**

It could. In Enterprise Frontier Safeguards (EFS, in beta), **Safety Case and Transcript storage** controls where Anthropic sends Safety Cases and Transcripts, the readable copies of your prompts and responses. **Not copied to your storage** means that Anthropic isn't copying either one to your storage.

On Claude Platform a bucket under that setting is optional. Without one, your team gets Safety Cases only if your organization has access to the Safety Cases API. Find out whether you have that access. If you don't, Safety Cases won't reach your team until you select a bucket there, and that bucket will receive Transcripts as well.